A QA analyst receives a ticket saying that a saved form sometimes comes back empty, and nobody knows which layer is at fault. Step 2, root cause analysis, of the Debugging Guide written for the coding agent in the archived `anthropics/riv2025-long-horizon-coding-agent-demo` repository splits such an investigation into three parts.

First, reproduce the issue consistently, identify the exact steps, and document them in `claude-progress.txt`. Second, isolate the problem domain: decide whether it is a frontend, backend or integration issue, name the specific component or file, and find the last working state with `git log --oneline`. Third, trace the data flow with logs at input, processing and output:

```javascript
console.log('[Component/Function] Input:', { param1, param2 });
console.log('[Component/Function] Processing:', intermediateResult);
console.log('[Component/Function] Output:', finalResult);
```

The guide lists fixing symptoms rather than causes as an anti-pattern, and this step targets the cause.